**`GET /v1/compliance/apps/sessions/local/{local_session_id}/messages`** is the Claude Compliance API endpoint titled "Retrieve local session messages". It reads the transcript of a single local session and, by default, returns the turns oldest-first. The one path parameter, `local_session_id`, is a string that selects the session. Two headers are defined for the request: `anthropic-version`, a string, and `x-api-key`, an optional string.

```
GET /v1/compliance/apps/sessions/local/{local_session_id}/messages
```